**Auditing our calls: which `/analytics/` endpoints need migrating?**

*We hit several Claude Enterprise Analytics API endpoints nightly. Which ones are flagged as old, and will they break?*

Four endpoints under `/v1/organizations/analytics/` are legacy, all of them cost and usage reports:

- `usage_report`
- `cost_report`
- `user_usage_report`
- `user_cost_report`

They remain supported, so your nightly job can keep calling them. Anything new that needs this data should use the Usage and Cost Analytics API, and Anthropic has a migration guide for moving an existing integration from the Claude Enterprise usage and cost reports to that API. No other Claude Enterprise Analytics API endpoint is legacy, so the engagement and adoption calls can stay as they are.